**Two kinds of notes, two kinds of skill**

Tomás leads a mobile team and keeps two documents for Claude Code: a style guide and a release procedure. He plans to turn both into reusable instructions and wonders whether one format suits both.

Each can become a Claude Code skill, a `SKILL.md` file of instructions. A skill file can contain any instructions, so neither document is ruled out. What helps him decide the contents is how each skill will be invoked.

There are two types of skill content. Reference content is knowledge that Claude applies to the current work, which describes his style guide. Task content is step-by-step instructions for a specific action, which describes his release procedure. The style guide should be available while the team codes. The release procedure is something Tomás wants to start himself with `/skill-name`, so he adds `disable-model-invocation: true` to its frontmatter.